The Linux glob expansion in Anthropic Sandbox Runtime (srt) denies as a whole any directory it cannot list. Nothing is bound back beneath the mount hiding it, `allowRead` and `allowWrite` paths included, since what the pattern matches under them cannot be found. The same goes for an entry that may be a directory: one the file system lists without a type and that cannot be looked at. A `denyRead` entry that cannot be inspected, or that leads to `/`, hides the nearest directory above it instead.